**Terminal and tab lookup in the Claude Code VS Code extension**

Terminal and tab lookup lets Claude, working in the extension's chat panel, check what you ran in VS Code's integrated terminal and which files you have open. You can type "why did my build fail?" and skip pasting the output. The feature requires extension version 2.1.339 or later.

Terminal output can contain secrets, or the contents of files that you keep from Claude. The extension masks likely secrets in the output that Claude looks up, but the masking can miss some of them.